**No session appeared, and nobody knows why**

Farid administers automation for an accounting practice. The deployed bookkeeping agent was due to execute this morning, yet no session exists for it. He has the identifier of the execution and wants a reason that he can pass to the team.

In Claude Managed Agents, a deployment run is the record of a single deployment execution, and it records session creation success or failure. Farid retrieves it from the Claude API's beta Get Deployment Run endpoint, `GET /v1/deployment_runs/{deployment_run_id}`, and reads the `error` field. That field is an object with `message` and `type`. The example response shows:

```json
"error": {
  "message": "message",
  "type": "environment_archived_error"
}
```

The `"message"` value here is placeholder text, and `"environment_archived_error"` is the error type used in the example. Farid copies both values from his own response into the ticket.